**`container_upload` for dataset analysis**

The `container_upload` block is the Claude Messages API's route for datasets that should be analyzed instead of read as text. The dataset is first uploaded through the Files API. The `id` from that upload then becomes the block's `file_id`, and the block passes the file to the code execution tool. Data analysis and visualization are its use cases.

```json
{
  "type": "container_upload",
  "file_id": "file_011CNha8iCJcU1wXNR6q4V8w"
}
```